A pairwise or continuous metric can replace a binary pass/fail metric in an eval to raise its resolution, the ability to see the effect being sought. It is one of the levers to offer when the noise floor exceeds either the headroom (ceiling minus baseline) or the smallest improvement worth shipping in a Claude API application. Ordered by cost, it comes third: more reps (repeated runs per case) is cheapest, more cases follows, and the metric change comes after both.